Working on a web front end, Lena gives her Claude Agent SDK agent access to the sibling `../api` folder too. That folder has its own packaged procedures under `.claude/skills/`, and she was about to symlink them into the web project so the agent could use them.

She can skip the symlink. These procedures are Agent Skills, and the SDK's project setting source covers more than the working directory: it also includes `<dir>/.claude/skills/` in each directory passed through `additionalDirectories` in TypeScript or `add_dirs` in Python. This works because the SDK hands those directories to Claude Code as `--add-dir`. Adding `../api` through that option makes `../api/.claude/skills/` discoverable. The project source loads under default `query()` options. If Lena sets `settingSources` (`setting_sources` in Python) explicitly, she must include `'project'` to keep these added-directory skills.